**Q: I look after tooling for a large engineering group, and I'd rather not ask every developer to add our internal Claude Code plugin marketplace by hand. It's on our self-hosted GitHub Enterprise Server. Is there a way to push it out centrally?**

Add it to the `extraKnownMarketplaces` setting in Claude Code's managed settings, the organization-wide policy configuration. Developers then get the marketplace without manual setup.

Two details matter when you write the entry. First, give a full git URL such as `https://github.example.com/platform/claude-plugins.git`, since the `owner/repo` shorthand resolves to github.com. Second, prefer HTTPS, because SSH clones fail on machines that don't already trust your GitHub Enterprise Server (GHES) host key.

Each developer still needs git access to the GHES host from their machine, as Claude Code clones with the credentials already there. GHES support is available on Team and Enterprise plans.